Picture a long support chat with twenty assistant replies. On Claude Haiku 4.5, only the newest reply's thinking blocks stayed in context. On Claude Haiku 5.5, whatever thinking blocks the earlier replies produced stay there as well, each adding to the input token count. A developer who wants to shed the older ones uses thinking block clearing, which removes them from the conversation.